Priyanka manages a catering company's Claude Team organization. New hires keep picking the most hands-off options, and a few have set up recurring jobs that run while nobody is watching. She has been policing this with reminders in the staff group chat.

Three switches in Organization settings > Capabilities, all of which apply to the unified Claude experience, do the job instead. With Allow "Skip all approvals" mode off, users can't choose "Skip all approvals" for scheduled tasks and the built-in browser. With Allow "Automatically approve" mode off, "Automatically approve" doesn't appear in users' mode selector. With Scheduled tasks off, scheduled tasks that run remotely are disabled for the organization.

If she wants the remote recurring jobs to continue without the option to skip approvals, she leaves Scheduled tasks on and turns off the first switch.